Claude's Microsoft 365 connector, which links Claude to SharePoint, OneDrive, Outlook, and Teams, has a browser check among its steps for authentication failures. Try a different browser, or clear your cookies and cache and sign in again. It's one check among several for a failed sign-in, alongside confirming that you chose the option matching your account, **Personal account** or **Work or school account**.